While a slow async tool call is open on the Messages API, Claude (on a model that supports async tools, such as Claude Sonnet 5.5) can run out of things to do or say before the result comes. It has two ways to pause. One is to end its turn, as it might when answering the user. The other is to call a tool that your application lists in `tools` and answers itself, known as the wait tool. Neither choice ends the slow call, whose outcome arrives in a later message.